When the model doing the work in an advisor tool setup (the executor) becomes Claude Fable 5.2, the model it consults (the advisor) can't be left on whatever was configured for Claude Fable 5.1. Suppose the advisor's `model` still reads `claude-fable-5-1`: that pairing isn't one Claude Fable 5.2 accepts, so the value needs updating. A Claude Fable 5.2 executor requires an advisor that is either Claude Fable 5.2 itself, set as `claude-fable-5-2`, or, for organizations with verified access, Claude Mythos 5.2, set as `claude-mythos-5-2`.